`javascript_exec` being off leaves one path to script open in the browser toolset (beta, Anthropic's Python and TypeScript SDKs). When Claude calls `navigate` with a `javascript:` URL, script runs in the current page anyway. The `confirm` approval callable receives that call under the member name `navigate`, like any other navigation. Refusing `javascript:` URLs is a duty of your driver, the code that operates the browser. In Anthropic's example setup, the URL policy, which checks `navigate` URLs, turns them away before `confirm` runs.